# Quick reference: if-then rules for Claude API user profiles

User profiles are a Claude API feature that lets Anthropic tell apart the traffic of your end customers, the customers who use Claude through your product or platform. Each rule below pairs a situation with the right response.

**If nobody outside your company uses Claude through what you build,** skip user profiles. They serve organizations whose customers reach Claude through the organization's product or platform, and a company that is its own only user has no need for them.

**If your access to Claude runs through a cloud platform,** user profiles are still available to you. Begin with the cloud platform setup guidance instead of the general steps.

**If you are on a cloud platform and intend to offer zero data retention (ZDR) to end customers,** put the question to your account team before anything else. They can tell you whether you can offer it.

**If an end customer's details change,** that is a job for user profile management, applied to the profile you already created for them.

**If Anthropic restricts or bans one of your user profiles,** that is the other event handled under user profile management.

**If an end customer asks to use an Anthropic program through your platform,** send them a link to the Verification Portal. A customer who wants the Cyber Verification Program is an example of this case.

The first rule decides whether the rest apply, so settle it first by asking whom your Claude requests are made for.